The `/login` command in Claude Code, Anthropic's command line tool for Claude models, lets a user who is already signed in with one account select a different login method.

```
/login
```

A member of a Team or Enterprise plan can run it, pick "Claude account with subscription", then select the plan and click "Authorize" at the OAuth prompt.